**Are custom slash commands in Claude Code limited to static text?**

*I've been writing my own slash commands and assumed they could only hold a fixed prompt. Can they pull in files or shell results, or ask Claude to think?*

They gained all three abilities in Claude Code 1.0.30, released June 24, 2025. That version extended custom slash commands in these ways:

- They could run bash output.
- They could @-mention files.
- They could enable thinking by including thinking keywords.

So a custom command written for 1.0.30 or later isn't confined to plain wording. It can combine bash output, references to files in your project, and keywords that turn thinking on. Check your version with `claude --version`.